Claude Fable, Claude Mythos, Claude Opus, Claude Sonnet and Claude Haiku carry different version numbers in Anthropic's Claude Platform migration guides, which cover moving from previous Claude versions to the latest models. Claude Fable and Claude Mythos are both at 5.2. Claude Opus and Claude Sonnet are both at 5.6. Claude Haiku is the only one of the five at 5.5.